Climbing gyms photograph their walls for a route-setting app, which asks Claude to mark every hold. Markers sit perfectly on small preview images but bunch toward one corner on full camera files.

Bounding boxes, click points and UI element positions from Claude are pixel coordinates with the origin at the top left. They refer to the image Claude processes, which is the submitted image after any resize. A preview within the model's limits is left at its size, so its coordinates match directly. A camera file over the limits is downscaled first, and its coordinates describe that smaller picture.

The limits are 2576 px on the long edge and 4784 visual tokens for Claude 4.7 and later models, and 1568 px and 1568 visual tokens for all others, with tokens counted as `ceil(width / 28) * ceil(height / 28)`. Coordinates for downscaled photos need converting back to the original size.